**Managed Agents vault: need to retire one credential, keep the rest. Which endpoint?**

Use the credential-level archive call, which takes both the vault ID and the credential ID:

```
POST /v1/vaults/{id}/credentials/{cred_id}/archive
```

In Claude Managed Agents (beta), a vault groups an end user's credentials for third-party services, and this endpoint targets a single one of them. Archiving it purges that credential's secret payload. Take care not to confuse it with the shorter path, `POST /v1/vaults/{id}/archive`, which archives the whole vault and cascades to all of its credentials. When the single credential is archived, a `vault_credential.archived` webhook event is emitted for anyone subscribed to it.